`drop_block` belongs in the eval runner's configuration during the three-arm experiment that validates a preserved-thinking migration on the Claude API. On models with preserved thinking, including Claude Fable 5.2 and Claude Haiku 5.5, this behavior makes the API drop reasoning that follows an edited part of the conversation, where `error` would fail the request. The experiment compares the current harness, the current harness with `drop_block`, and the fixed harness with `drop_block`. For this experiment the setting never goes into production code.